**Must my prompt say something like "use the PowerPoint skill" for an Agent Skill to kick in?**

A plain description of the task is enough. Take a Claude Messages API request to `claude-opus-5-6` that lists the `pptx` Skill in `container.skills`, enables the code execution tool, and asks, "Create a presentation about renewable energy with 5 slides". Claude automatically matches that task to the PowerPoint Skill, loads the Skill's full instructions, and then runs the Skill's code to build the presentation.

The staged loading is called progressive disclosure. At the first level, Claude loads only each Skill's metadata (its name and description) at startup to learn what is available. Loading the full instructions of the relevant Skill is the second level.